Anthropic Python SDK upgrades sometimes appear to do nothing: the latest version of `anthropic` has been installed, but a feature that it should bring is missing. The probable cause is a Python environment that is still using an older version of the package. Confirm this from within that environment:

```python
import anthropic

print(anthropic.__version__)
```

The output is the version being used at runtime, which you can compare with the release you meant to install.